A developer at a print shop wants Claude to open customer files in a desktop layout program and export them. She has sketched a single home-made function that takes a free-text command such as "click here" or "type this", and she is unsure how much of an interface she has to design herself.

The computer use tool already defines that interface. Through it, Claude receives screenshots of a desktop and uses the mouse and keyboard. It is made up of 17 tools.

In the Python and TypeScript SDKs, the computer toolset class, in beta on select models through the Messages API, connects those calls to her desktop. She supplies the driver that operates the desktop, because the SDK includes neither a desktop nor a ready-made driver. The `configs` constructor option sets which members of the toolset are enabled, and `confirm` takes a callable that approves or refuses each call.